**I assumed `coworkEgressAllowedHosts` was obsolete and renamed it everywhere to `allowedEgressHosts`. Was that safe?**

Not everywhere. `coworkEgressAllowedHosts` is the earlier name of `allowedEgressHosts`, the key that lists the hosts the network sandbox allows in Claude Desktop Code sessions, and two situations still call for it. Use the earlier name on a Claude apps gateway, and use it for Claude Desktop versions before 19.28495.0.

The reason is that an earlier version of Claude Desktop ignores the newer name. Go back through the configurations you changed and restore `coworkEgressAllowedHosts` in any that involve a Claude apps gateway or target devices running a version older than 19.28495.0.